Joon is a hobbyist setting up phone automation over a weekend. Python is on his machine and his handset is connected, but one prerequisite for handling Python packages is still missing, and he wants the exact command.

Android-MCP, a lightweight MCP server that bridges AI agents and Android devices, requires UV, which its Claude marketplace listing describes as a fast Python package manager. UV is one of the minimum requirements, together with Python 3.13 or higher and Android Debug Bridge (ADB). The listing gives this installation command:

```
curl -LsSf https://astral.sh/uv/install.sh | sh
```

Joon runs that line to install UV. If he needs more than the single command, the listing points to the UV documentation at https://github.com/astral-sh/uv for detailed installation instructions.